`budget_tokens` is the setting behind extended thinking, the manual thinking mode from earlier Claude models, and that mode is deprecated on Claude Sonnet 4.6. The model's thinking mode is adaptive thinking instead. Under it, Claude Sonnet 4.6 works out for itself how much to think, and the developer steers that choice with the effort parameter, whose Claude API default on this model is `high`.